The backend of a flight-rebooking assistant runs on Google Cloud, where it can already get a signed token stating which workload it is. Its developer wonders whether that token can be turned into access to the Claude API, and what the steps would be.

Workload Identity Federation on Claude Platform does this through an exchange. First, the workload presents a signed JSON Web Token (JWT) issued by its identity provider. Anthropic then checks that JWT against the trust rules the organization has configured in the Claude Console. If it passes, Anthropic returns a short-lived Anthropic access token. The returned token is bound to a service account, a non-human identity in the developer's Anthropic organization, so the backend's calls act as that account. The provider's JWT proves who the workload is, and the Anthropic token is what goes on Claude API requests.